**Claude for Desktop as a test host for MCP servers**

Claude for Desktop is an MCP host that can be used to test a Model Context Protocol (MCP) server. The latest version can be installed from https://claude.ai/download, and an existing installation should be updated to the latest version before testing. Servers are registered in the app's configuration file, `claude_desktop_config.json`. After editing that file, save it and restart Claude for Desktop.